# How to upload a plugin from a working directory into a named marketplace

Use these steps with the Python SDK and the Plugins API, which is open to Claude Enterprise organizations only. The Enterprise Admin API key needs `write:plugins` for the upload.

1. **Pick the destination.** The optional `marketplace_id` must name an organization-owned `manual` marketplace. Look up its ID with `GET /v1/organizations/plugin_marketplaces`. If you omit the field, the plugin lands in the library marketplace, which is created on first use.

2. **Pair every file with its path.** Pass each file as a `(filename, file)` tuple. A file object passed without a tuple is sent under its base name and loses its directory.

```python
client = anthropic.Anthropic()

with (
    open(".claude-plugin/plugin.json", "rb") as manifest,
    open("skills/account-research/SKILL.md", "rb") as skill_md,
):
    plugin = client.organization.plugins.create(
        files=[
            (".claude-plugin/plugin.json", manifest),
            ("skills/account-research/SKILL.md", skill_md),
        ],
        marketplace_id="marketplace_01Lp8uM5qS1yG6tV3aW4kQ7r",
    )
```

3. **Read a refusal by its status.** The call sends `POST /v1/organizations/plugins`. An ID that is not a marketplace of your organization gives `404`, and a member's personal marketplace gives `403`. A marketplace that is synchronized from Git, or that already has 1,000 plugins, gives `400`. In that case upload to a different `manual` marketplace, or make the change in the repository. A `400` can also mean that the files break the upload requirements, and a body larger than 200 MB gives `413`.

4. **Watch skill names if you drop `marketplace_id`.** When the plugin goes into the library marketplace and one of its skills, such as `account-research`, has the name of an organization skill, the request fails with `409` `skill_name_taken`. Either rename the skill in the plugin or remove the organization skill in claude.ai.